The Recommend part of the post-baseline check-in in Anthropic's single agent loop kit proposes where to begin changing a multi-agent system. It names the first change from the worklist, explains why that one was picked, and says what the baseline, the measured run of the unchanged system, shows about it. One example of such evidence is which currently failing task the change should fix.